Federation issuer, federation rule and service account are the Claude Platform resources behind Workload Identity Federation for an Idira Secure Workload Access (SWA) workload. The issuer registers the SWA trust domain's issuer URL. The rule matches the workload's SPIFFE ID and targets a service account, which is the identity that the workload acts as when calling the Claude API. Whoever performs the setup must be permitted to create all three kinds of resource in the Claude Console.